The Admin API, which manages a Claude Console organization through endpoints under `/v1/organizations`, accepts three kinds of credential:

- An OAuth token with the `org:admin` scope.
- An Admin API key.
- A personal or service account key that isn't scoped to one workspace.

Creating either of the first two is reserved for organization admins. An API key that is scoped to a single workspace is not on the list and can't call the Admin API.